`tunnel-ca` is a placeholder in the command that loads your own new certificate authority (CA) into a Helm install of a Claude Enterprise MCP tunnel: substitute a new Secret name for it. Run the command in each cluster, from the directory that holds the `ca.crt` and `ca.key` to deploy, and use your install's name if it isn't `mcp-tunnel`.

```bash
kubectl -n mcp-tunnel create secret generic tunnel-ca \
  --from-file=ca.crt --from-file=ca.key
```

Then write down the old Secret's name from `certificates.caSecret` before setting that value to the new name.